After sending a document as a link, the author may want to know whether it was read. Three measurements address that question: who opened the link, how many page views it received in total, and the time spent per section. These are the engagement figures that the Claude marketplace listing for Docfarm, a document hosting and sharing plugin, says it shows to users.